A support lead, Kofi, has been working with Claude in one Slack thread since morning. At noon his admin announces that Claude can now reach the company's AWS account, but Kofi's thread shows no sign of it, while a colleague's fresh thread works right away.

That difference is expected with a Claude Tag AWS role connection, the setup that lets Claude sign in to an IAM role. New threads pick up the connection on their own. In a thread that was already running, the first step is simply to ask Claude to use AWS. If Claude still can't, Kofi sends this message in that same thread:

```text
@Claude !restart
```

Claude then continues from a fresh session with the organization's current configuration. The channel must be one where the role's access bundle applies.